# The reach and cost of an output style in Claude Code

An output style changes the instructions that Claude Code gives Claude. It suits a need that holds for every response in a session, such as a consistent voice, length, or format, or a different role for Claude, and a single command swaps one style for another. Its force is that of an instruction: Claude follows it, but nothing enforces it. Requirements that concern only some responses, or that cannot be allowed to fail, call for another feature.

## Which conversations a style reaches

The main conversation uses the selected style. So does a fork, because a fork takes over its parent's whole conversation together with the parent's system prompt. Other subagents are outside a style's reach, since each runs a system prompt of its own.

That separation is the reason subagents exist as a distinct feature. When a focused task needs a helper with its own instructions, model, and tools, a subagent is the right choice and an output style is not. The subagent works in a separate context and hands a summary back to the conversation that started it.

## What a style costs in tokens

A style affects both sides of the token count. On the input side, its instructions add tokens, although prompt caching lowers that cost once the first request of a session has been made. On the output side, the effect depends on what the style asks for. Two built-in styles, Explanatory and Learning, are designed to give longer responses than Default, the state in which no style is selected. Explanatory adds short `Insight` blocks about its choices, and Learning adds those blocks and also asks you to write some code. Both increase output tokens.